Why does a retried request get charged for writing its cache again after a refusal in a Claude Message Batch? The original request ran in an asynchronous batch of Messages API calls, a safety classifier declined it, and the application resent it to another model. No credit token accompanied the refusal, so the retry pays for any cache write itself. The mechanism that is missing in this case is fallback credit, which batch refusals do not carry.